**Default provider authentication in the Claude Code base action**

Of the providers that the base action in anthropics/claude-code-action supports for running Claude Code in GitHub workflows, the default is the Anthropic API. A workflow that relies on this default must give the action an API key. The key is passed as an action input, and the name of that input is `anthropic_api_key`. The other two supported providers are AWS Bedrock and Google Vertex AI.